**I sort of assumed the Cloze MCP Server was just for looking things up in my Cloze account. Is it read-only, or can I actually get work done through it?**

It is not described as read-only. The Cloze MCP listing in the Claude Marketplace, which covers Cloze Relationship Management, names four kinds of work that users can do through the Cloze MCP Server: creating contacts, managing leads, prepping a listing and launching a campaign. Its wording is: "Whether you’re creating contacts, managing leads, prepping a listing, or launching a campaign - you can do it all via the Cloze MCP Server." That claim comes from the listing itself, which also says the server lets you both access your Cloze data and take action.